Code Review, Anthropic's review feature for Claude Team and Enterprise organizations, got quicker when it became generally available. By Anthropic's account, most reviews now finish in 6 to 10 minutes, where they took about 20 minutes during research preview. Anthropic summarizes the difference as about 3x faster. The 6 to 10 minute range describes most reviews and is not stated for every one.